**Keeping Auto mode working past the February 2027 cutoff**

*Claude Desktop on 3P, Claude API as provider. What do I have to do so Auto mode survives?*

Complete two tasks before Claude Code's built-in safety check ends on February 16, 2027, at 10 AM Pacific Time (18:00 UTC). That check reviews Auto mode actions when the model provider doesn't.

1. Confirm that the provider reviews actions. Test this separately for every model that your users can select.
2. Update every device to Claude Desktop 19.9903.1 or later, because Auto mode turns can fail on older versions after the cutoff. If you install Claude Code on SSH hosts yourself, update those hosts first.

If the provider still isn't reviewing actions for a model your users need by then, turn off **Allow Auto mode** (`autoModeEnabled`).